# How to Roll Out Agentic Coding in Three Steps

This procedure follows Anthropic's article "How to scale agentic coding across your engineering organization." The article advises against two extremes, deploying to everyone at once and running lengthy pilot phases. It recommends building expertise incrementally while maintaining momentum.

**Step 1: Start with super users.** Assemble a pilot group of 20-50 developers who already use AI-assisted tools. Their job is to validate the technology against your codebase, identify useful workflows and develop the internal expertise that broader adoption will draw on. Ask them to document what works and also what doesn't, so that opportunities and challenges both surface before access expands.

**Step 2: Launch with a hackathon.** Consider bringing the whole organization together for a kickoff event instead of a phased rollout in which teams wait for access. Pilot users share the techniques and prompts they have developed while everyone experiments. According to the article, the low-stakes setting often changes the perspective of skeptical engineers once they have hands-on experience, and it surfaces creative applications that the pilot group may not have considered.

**Step 3: Scale through internal expertise.** As more people use the tools, move the pilot group into an advisory role. Its members can run workshops, create educational content and help colleagues who run into challenges. Anthropic says this tends to work better than external training programs, because internal champions understand your specific environment, can draw examples from actual projects and know your particular pain points.